Security review and vetting of Agent Skills in an enterprise covers two distinct questions. "Are Skills safe in general?" is a matter of platform-level security. "How do I vet a specific Skill?" is handled Skill by Skill, with two tools: a risk tier assessment that evaluates the Skill against indicators such as code execution and hardcoded credentials, and an eight-step review checklist. Both come before deployment, and the checklist applies to Skills from third parties and from internal contributors equally.